**Skill metadata in the system prompt**

Skill metadata means the `name` and `description` fields in an Agent Skill's YAML frontmatter. At startup, those fields are loaded into Claude's system prompt for all Skills. Pre-loading stops there. `SKILL.md`, the main instruction file, is read on demand, as is every other file in the Skill: Claude uses bash Read tools to access them from the filesystem at the point where they are needed.